# How to let Claude open pull requests through the self-hosted Agent Proxy

These steps apply to Claude Code sessions on self-hosted runners behind the Agent Proxy (public beta) that don't use Anthropic-managed git, the git access that claude.ai sets up for a session.

The proxy doesn't carry GitHub's GraphQL API or git over SSH. Because the `gh pr` commands call GraphQL, they fail, and pull requests have to go through GitHub's REST API. Placing a real token in the session's `GH_TOKEN` variable doesn't help either: on requests to github.com and its subdomains the proxy removes the session's `Authorization` header, so `gh` gains no access from it.

1. Get a GitHub token that has no admin rights.
2. Choose a bundle that applies to these runners' sessions, and add two credentials to it with that token:

   | Purpose | Type | Host | Details |
   | :- | :- | :- | :- |
   | REST API calls | Bearer | `api.github.com` | Claude can then call the API with `curl` |
   | Branch pushes | Basic | `github.com` | Username `x-access-token`, password is the token |

3. If you restrict which methods the credentials may be used with, leave `GET` and `POST` allowed.
4. Optionally, let Claude use `gh api` with the Bearer credential. Install the GitHub CLI in the runner image, then set a placeholder in the runner's environment:

   ```
   GH_TOKEN=unused
   ```

The placeholder exists only because `gh` needs a token in order to start. Access comes from the Bearer credential saved in the bundle.